**Q: What value goes in `iss` on SPIRE tokens for Claude API federation?**

Use the same value you register as `issuer_url` on the federation issuer in Anthropic's Workload Identity Federation (WIF). The `iss` claim on your JWT-SVIDs (SPIFFE's signed JWT identity tokens) and that registered value must be equal.

In `discovery` mode, where Anthropic reads an OIDC discovery document over public HTTPS, the value is the public URL of your discovery endpoint. SPIRE takes it from the `jwt_issuer` server setting:

```text
server {
    jwt_issuer = "https://oidc-discovery.prod.example.com"
    # ...
}
```

With that configuration, you would register `https://oidc-discovery.prod.example.com` as the `issuer_url`. The trust domain is independent of this URL, and the two don't need to share a hostname.